A travel itinerary builder drops any Claude Messages API request that fails with an encryption-key error, on the theory that all such errors need a human. During a brief outage of the company's key service, it discarded requests that returned a 503 with this code:

```
cmek_key_unreachable
```

Those requests could have been retried. The workspace uses a customer-managed encryption key (CMEK), held in the company's key management service (KMS). When Anthropic can't reach that key, for example during a KMS outage, Messages API requests that fail this way return a 503 error with the code `cmek_key_unreachable`. The failures last until Anthropic can reach the key again.

The handler should retry on this code and treat `cmek_key_disabled` separately. That 400 error means the key is disabled, and re-enabling the key is the remedy.